**Q: We run procurement and I've looked at Anthropic's ready-made Claude plugins. When does it make sense to skip them and make our own?**

Anthropic's pre-built plugins target common roles such as Sales, Finance and Legal, and adding your company's context to one can help tailor it. Building from scratch fits three situations:

- Your workflow has specifics that no existing plugin covers, and customizing one still leaves a gap.
- You want institutional knowledge, meaning your standards, judgment calls and process docs, packaged so the whole team follows one playbook.
- Claude has to coordinate across your tools, drawing on a particular set of data sources, applying particular criteria and producing a particular deliverable.

If your procurement process matches any of these, a custom plugin is the fit. Plugins require a paid Claude plan.